A developer building a budgeting dashboard for an internal DevOps assistant notices that input token counts rose after the assistant gained the ability to request shell commands, even on turns where no command ran. She wants a fixed figure for each model that the team uses.

The increase comes from the definition of the Claude bash tool, which lets Claude name shell commands for the application to run. The definition is a short entry in the request, shown here in Python:

```python
tools=[{"type": "bash_20250124", "name": "bash"}]
```

On Claude 4.7 and later models, and on Claude Mythos Preview, this entry costs 325 extra input tokens per request. On Claude 4.6 and earlier models it costs 244. A request to `claude-opus-5-6` carries 325 tokens for the definition, and one to `claude-sonnet-4-6` carries 244. The tool use system prompt and any command output are counted separately.